**Q: I'm new to Claude Code. How do I stop old or unneeded material from being sent to the model, and how do I see what's in there to begin with?**

Lydia Hallie's Claude Code article from August 14, 2026 suggests two commands. Run `/clear` between tasks, which prevents irrelevant context from earlier work being sent back to the model and can reduce token usage. Then, once in a fresh session, run `/context`. It shows what is already loaded, such as your `CLAUDE.md` file and MCP tool definitions, so you can cut out anything unnecessary. The first command handles leftovers from a previous task, and the second reveals what a session carries from the start.